**My homemade Stop hook writes the word "null" into the reply file on some turns in my self-hosted Claude Code tests. Why?**

The `last_assistant_message` field is absent from the Stop hook's stdin JSON when the final assistant turn had no text, such as a tool-use-only turn. The `e2e-stop-hook-capture.sh` script for testing Claude Code self-hosted environments (public beta, Team and Enterprise plans) handles this with a `// empty` filter, and it requires `jq`:

```sh
jq -r '.last_assistant_message // empty' >> "$E2E_REPLY_DIR/$sid.txt" 2>/dev/null
exit 0
```

Here `$sid` is the session ID and `E2E_REPLY_DIR` is the reply directory. The filter turns a missing message into a zero-byte write instead of the literal string "null". The script always exits 0, so it never fails the turn. Install it on test runners only.